**How do I set a default model for the helper agents Claude Code spins up, separate from my main chat?**

Use `CLAUDE_CODE_SUBAGENT_MODEL`. It sets the default model for three kinds of agent in Claude Code: subagents, agent team teammates, and workflow agents. It is a default in the strict sense, applying to agents that haven't been assigned a model in some other way.

The value can be an alias such as `haiku` or a full model name:

```bash
export CLAUDE_CODE_SUBAGENT_MODEL=haiku
claude
```

Setting the variable to `inherit` does nothing extra, since Claude Code treats that value exactly as if the variable were unset.